**Q: I assumed an interactive UI means adding sessions to my MCP server. How much transport code changes in the MCP Apps quickstart?**

None of it changes. Everything below `buildServer()` in `server.mjs` stays as it was in the first quickstart, "Build your first MCP server for Claude". The JavaScript server (1.x MCP SDK) uses stateless Streamable HTTP: every MCP message arrives as a POST to `/mcp`, and each request gets a fresh server. Setting `sessionIdGenerator: undefined` means no sessions. GET and DELETE on `/mcp` return 405. In this code, `app` is the Express app and `buildServer()` registers the tool and UI resource.

```js
app.post('/mcp', async (req, res) => {
  const server = buildServer();
  const transport = new StreamableHTTPServerTransport({ sessionIdGenerator: undefined });
  res.on('close', () => { transport.close(); server.close(); });
  await server.connect(transport);
  await transport.handleRequest(req, res, req.body);
});
const notAllowed = (req, res) => res.status(405).json({ jsonrpc: '2.0', error: { code: -32000, message: 'Method not allowed.' }, id: null });
app.get('/mcp', notAllowed);
app.delete('/mcp', notAllowed);
```